After each draft of a museum audio-tour script, someone on the curatorial team types up notes such as "stop 4 lacks a date, stops 1 to 3 are fine" and pastes them back to the agent. The developer wants that review-and-return step to run without a person relaying it.

Outcomes in Claude Managed Agents, a beta feature, close this loop. Defining an outcome brings in a grader, an evaluator that compares the artifact with a rubric (a markdown document of criteria). What the grader returns is an explanation. It either sums up which criteria passed and which failed, or it confirms that the artifact satisfies the rubric. The explanation then goes back to the agent as input for its next iteration. The curators' standards belong in the rubric, sent with the `user.define_outcome` event.